A freelance developer, Luca, has written code that parses what comes back when he fetches one item attached to an agent session. Now he is adding the call that changes such an item, and he asks whether its reply needs a different set of cases.

It needs the same three. The beta Sessions Resources API in the Claude API defines `ResourceRetrieveResponse` as the requested session resource and `ResourceUpdateResponse` as the updated session resource. Each is one of the same three types:

```
ResourceRetrieveResponse = BetaManagedAgentsGitHubRepositoryResource or BetaManagedAgentsFileResource or BetaManagedAgentsMemoryStoreResource
ResourceUpdateResponse = BetaManagedAgentsGitHubRepositoryResource or BetaManagedAgentsFileResource or BetaManagedAgentsMemoryStoreResource
```

These types stand for a GitHub repository, a file and a memory store. Luca keeps one branch for each and runs both the retrieve response and the update response through those branches.